Settings in the Claude app for iOS is opened from the side menu. With that menu showing, the user taps the control at the bottom left. This control can look like a gear, or it can display the user's initials or photo. Settings is also where the sign-up for Claude Pro continues, through the "Get more Claude" card.